**Q: This one is driving me mad. Claude writes precisely the files I wanted during `claude plugin eval`, I can see the right text in them, and every case still scores zero. What's going on?**

Look at what your graders point at. A grader is the pass/fail check attached to each eval case for a Claude Code plugin, and yours are targeting `files`. That value is only the list of paths that were created, so a check for text inside a file never sees the text.

To grade the contents of a file, use this value, with the real path filled in:

```yaml
{ source: file, path: <path> }
```

Set it as the grader's `target` or `focus`. A `regex` grader has the `target` option, and an `llm` grader, where a judge model votes on a rubric, has `focus`.